**Someone told me that adaptive thinking fully fixes the clash between thinking and forced tool use. Can I count on that for every model?**

Only half of that is right. Forced tool use, meaning a request that obliges Claude to call a tool, returns an error under extended thinking (`thinking.type` set to `"enabled"` with `budget_tokens`). Under adaptive thinking (`"adaptive"`), the blanket error gives way to a per-model outcome: whether forcing works depends on which model receives the request.

Don't generalize from one model to another. If your Claude API migration relies on forced tool calls, confirm the behavior for the specific model you're targeting, and include such requests in the sample you test before moving traffic.